Claude Fable 5.1 at `high` effort posted the best score in Anthropic's DeepResearch Bench II runs, counted over the 44 research tasks that every setting answered and the judge fully graded. It led Claude Opus 5.5 at `medium` by 2.8 points (95% interval 1.4 to 4.3) and Claude Sonnet 5.5 at `high` by 5.2 points (4.0 to 6.5). Its cost was $6.10 USD per task, against $1.68 USD for Opus 5.5 and $1.13 USD for Sonnet 5.5.